Effort levels are not uniform across Claude models. Effort sets how many tokens Claude spends on a response, and Anthropic's comparison example loops over `low`, `medium`, `high`, `xhigh` and `max`, but a given model may lack some of them. The Effort page of the Claude Platform documentation lists the models that support `max` and `xhigh`. Any level that a model does not offer should be taken out of the loop before it runs.